An office manager at an architecture firm wants out of an equipment lease that requires 60 days' notice by certified mail. He planned to post the letter on the deadline itself, and then wondered whether it has to arrive by then.

The renewal-tracker skill, part of the commercial-legal plugin in Anthropic's claude-for-legal GitHub repository, accounts for transit time with this calculation:

```
send_by_effective = cancel_by_effective - transit_buffer_days
```

Here `cancel_by_effective` is the last business day on which notice is effective, `transit_buffer_days` is the allowance for delivery, and `send_by_effective` is the date the notice must be sent. The skill's notice-transit rule says to fire the red, orange and yellow urgency alerts off `send_by_effective`. Its reason is that a 60-day window with a certified-mail requirement is really about 55 days, and a tracker alerting on the received-by date misses the deadline.